**Q: Since moving to Claude Opus 5.6, my prompt cache seems to be gone after long test runs. Why?**

The prompt cache on the Claude API lasts 5 minutes by default, and it can expire while a long command is running. Claude Opus 5.6 can be more likely to run long commands or tests, which makes this easier to hit. A test suite that takes eight minutes, for example, outlasts the default duration. If your commands take longer than 5 minutes, use the 1-hour cache duration. Writes to the 1-hour cache cost more, so check how long your commands actually take when choosing between the two.